A sermon-outline tool prints each fragment from Claude and immediately forgets it. When a timeout strikes near the end, the minister has to wait for the whole outline again.

Recovering an interrupted Claude stream begins with keeping everything that arrived successfully before the error. With the Python SDK:

```python
received = []
try:
    with client.messages.stream(
        model="claude-opus-5-6",
        max_tokens=1024,
        messages=messages,
    ) as stream:
        for text in stream.text_stream:
            received.append(text)
except Exception:
    partial = "".join(received)
```

The tool then sends a continuation request. For `claude-opus-5-6`, as for all Claude 4.6 and later models, that means a user message holding `partial` and an instruction to continue. The rest of the outline streams from the point of interruption.

Text is the only content that resumes like this, because `tool_use` and `thinking` blocks cannot be partially recovered. A stream with structured outputs or strict tools is discarded and re-sent instead.